**Owner and engineer in a Claude Enterprise MCP tunnel setup**

Owner, meaning a user with the Owner or Primary Owner role, is the person who works in claude.ai: creating the MCP tunnel and issuing its tokens. The engineer handles the deployment of the tunnel stack. On Kubernetes that means Helm, Argo CD, `kubectl apply`, or Kustomize; on a Linux host it means Docker Compose. With the stack deployed, the organization's MCP servers get added as connectors.